A UX designer is reviewing the help panel of a ticket-selling website. The draft shows several unlabeled numbers, and she worries that a customer asked by a support agent to "read me the code" will not know which to pick.

The panel uses Zoom Cobrowse, where an agent's token is issued after a PIN is validated. The "Two Roles Pattern" guide in the Zoom plugin of Anthropic's knowledge-work-plugins repository addresses her concern directly: always show one clearly labeled PIN in the UI, and reuse that same value in agent links. It offers "Support PIN" as an example label.

She revises the panel to display a single PIN under that label and asks the developers to put the identical value in any link sent to agents. According to the guide, that value should come from the customer SDK event `session.on("pincode_updated", ...)`.